**Q: If I block a Purview label in Claude Enterprise, people keep the same Microsoft 365 access to those files as before, right?**

Right. Blocking a Microsoft Purview sensitivity label in Claude Enterprise doesn't change anyone's access in Microsoft 365. The block applies to Claude: once an Owner picks a label, Claude won't act on files and email carrying it in the Microsoft 365 connector or in Claude for Excel, PowerPoint, Word, and Outlook. Someone using one of those add-ins sees a message that Claude is unavailable for that document or email. Anthropic announced label blocking on December 9, 2026, noting that it depends on the labels Microsoft reports and doesn't cover all files or surfaces.